Ireland's DPC (Data Protection Commission) is described in the Regulatory Source Catalog as the lead data protection authority for most US tech firms and a critical source for GDPR enforcement against US companies. The catalog, a reference file for the reg-feed-watcher skill in Anthropic's claude-for-legal regulatory-legal plugin, lists the DPC news page at `https://www.dataprotection.ie/en/news-media/latest-news`, covering inquiries, decisions and guidance. As of its May 2026 check, no public RSS was located, so it says the page is worth a change-detection or email subscription.